Each time an Anthropic employee looks at an organization's retained covered content (in-scope prompts and responses from Claude Code sessions or the Claude Messages API), a new activity lands in that organization's Compliance API Activity Feed, provided Access Transparency is enabled. An analyst who wants to pick these human views out from the other entries in the feed should look for the name `anthropic_access`.